**Q: I enabled Claude in Chrome in our organization settings. Doesn't that automatically let Cowork use the extension too?**

It doesn't. On Team and Enterprise plans, Claude in Chrome and Claude Cowork are managed separately. Enabling Claude in Chrome for your organization lets users use the browser extension. Whether Claude can use that extension within Cowork is a separate capability setting. There is also a practical requirement: users' browsers still need the extension, either deployed to them or installed by them. If Claude isn't using the extension in Cowork, check the capability setting and check that the extension is present in the user's browser. Cowork's admin settings are described in the Help Center article "Use Claude Cowork on Team and Enterprise plans."